# Design Note: Why Stale Prompt Text Hurts in Two Different Ways on Claude Models

Prompts for the Claude API age because model generations differ in how they respond to instructions. Text added to prop up an older model stays in the file after that model is gone. The damage takes two forms, and telling them apart helps predict what a cleanup will return.

**Text that is obeyed too literally.** Instructions such as "be maximally thorough," "verify twice," or a mandatory step-by-step procedure were compensations for an older model. A newer Claude model carries them out to the letter, so the bill grows through extra tool rounds and extra writing while accuracy stays put.

**Text that no longer fits.** The second kind costs correctness. Anthropic's support-desk evaluation tested three such items on Claude Opus 5: a retired thinking setting, rules that contradict each other, and a hand-rolled reasoning scratchpad that conflicts with the model's own thinking. Removing each one brought accuracy back.

**What two migrations showed.**

| Migration (support-desk evaluation) | Effect of a prompt audit |
| --- | --- |
| Claude Opus 4.8 to Claude Opus 5 | Cheaper than unaudited prompts, and more accurate beyond the noise |
| Claude Sonnet 4.6 to Claude Sonnet 5 | Lower cost per ticket, same accuracy |

Without the audit, the Opus 4.8 prompts had cost more per ticket on Claude Opus 5 with accuracy unchanged.

**Scope.** An audit should check against the model now in use and be repeated at each model change. It should extend to tool descriptions and skills, where the same patterns tend to turn up.